**A busy team looks idle**

An airline's engineering office runs an adoption scorecard for its AI coding tools. The booking-systems team works in Claude Code every day, yet the scorecard shows none of that work. A developer has spent a morning checking date filters and user mappings without finding a bug.

The scorecard reads the Claude Enterprise Analytics API, which reports engagement, adoption, and cost data for Claude Enterprise organizations. The booking team uses Claude Code through Amazon Bedrock. This is a known limitation: the Claude Enterprise Analytics API does not return Claude Code activity for usage through Amazon Bedrock, so changing the query will not surface it.

The developer should record which teams use Claude Code through Bedrock and label that usage as outside the report's coverage. An empty result for those teams gives no evidence about how much they use Claude Code.